**Code review flagged my C# parsing of a Claude structured output because it takes for granted that a text block exists. What's a safer way to write it?**

Filter by block type and parse only when a match turns up. With a raw JSON schema, structured outputs deliver the JSON as the text of a text content block. Anthropic's example for the Claude C# SDK guards that lookup like so:

```csharp
if (response.Content.Select(block => block.Value).OfType<TextBlock>().FirstOrDefault() is { } textBlock)
{
    var result = JsonSerializer.Deserialize<JsonElement>(textBlock.Text);
    Console.WriteLine(result);
}
```

`Select` reads each block's `Value`, `OfType<TextBlock>()` keeps the text blocks, and `FirstOrDefault()` takes the first one or null. The `is { }` pattern matches only a non-null value, so `textBlock.Text` is deserialized into a `JsonElement` only when a block was found.